**A request builder that copies too much**

A veterinary clinic's scheduling assistant builds each request by cloning the previous one. After a turn that paused, resumed and then asked for appointment lookups, the request carrying the lookup results still contains the old continuation token.

Under Resumable Messages (beta on the Claude API, header `resumption-2026-10-08`), returning client tool results is a different step from resuming. Once `stop_reason` is `tool_use` and the app has run its calls, it adds a new `user` message containing one `tool_result` for each call that it ran. That request keeps the feature switched on but leaves the resumption token out:

```json
"resumption": {"type": "enabled"}
```

The builder should therefore drop `token` from the cloned request while keeping the `resumption` field itself. Skipped calls aren't run, and results are sent only for the calls that were.